**Delete**, in a Claude project's sidebar menu, removes the project together with its threads, its memory, and its files, and turns off the project's scheduled tasks. There is no way to undo it. Work already on GitHub stays put: branches and pull requests that the threads pushed aren't affected. Projects, in which Claude starts a thread for each task, are in public beta on Pro, Max, Ultra, Team, and Enterprise plans.